Recommended, Balanced, High Savings and Agent-Built are four types of cloud commitment plan that a user can build, compare, edit and apply by talking to Claude in plain language. Modeling renewals and exchanges is possible in the same way. These planning functions are part of the Archera connector, listed in the Claude marketplace for AWS, Azure and Google Cloud commitments.